**What's the long `signature` string on Claude thinking blocks? Can I decode it or check its length?**

Treat it as an opaque value and do neither. The `signature` field contains Claude's full thinking in encrypted form. The Claude API relies on it for two jobs: confirming that Claude really wrote the block, and restoring that reasoning when you send the block back on a later request. Your code shouldn't parse the string or assume any particular length, which rules out a length check or a storage column sized to one sample. The `display` setting, which controls the readable `thinking` text, has no effect on it. You get the same signature whether `display` is `"summarized"`, `"omitted"`, or another value.